To let Claude Code's sandboxed commands read the credential locations it normally hides, like `~/.aws` and `~/.ssh`, a user can switch the default hiding off. The exposure includes the files that hold Claude Code's sign-in tokens. A user-level choice has no effect when the `filesystem.allowManagedReadPathsOnly` setting is on, because only organization-deployed managed settings can then make it. On Claude Code v2.1.341 or later, the change is `{"sandbox": {"credentials": {"preset": "none"}}}` in `~/.claude/settings.json`, which sets `sandbox.credentials.preset`.